An open-source maintainer gave Claude a tool for finding issues in his tracker and described it as "Searches for issues." Now it gets called for comments and pull requests, which it cannot search.

The tool-design reference of the `build-mcp-server` skill (`mcp-server-dev` plugin) uses that very line as its bad example, warning that Claude will call it for anything vaguely search-shaped, including things it can't do. It calls an MCP tool's description "the contract", the only thing Claude reads before deciding whether to call the tool, and advises writing a one-line manpage entry plus disambiguating hints:

```
search_issues — Search issues by keyword across title and body. Returns up
to `limit` results ranked by recency. Does NOT search comments or PRs —
use search_comments / search_prs for those.
```

This version says what the tool does, what it returns and what it doesn't do. The last part prevents wrong-tool calls.